**I loved the AI Fluency course for teachers and want to share it at my school, but building a whole workshop from scratch sounds like a lot. Do I have to make my own materials?**

You don't. The Claude Academy course AI Fluency for pK-12 Train the Trainer gives you a ready-to-run workshop deck, a facilitator guide, and grade-band exercises. With those, you can walk a room of colleagues through the same journey that you took in AI Fluency for pK-12 Educators, and you deliver it in your own voice. The kit is meant for facilitators who have already built their own fluency through that main course, which fits you once you have completed it.